Twenty items per page is what a list of Workload Identity Federation (WIF) service accounts, issuers or rules returns from the Claude Admin API when no size is given. Any size from 1 to 100 can be requested with `limit`. To continue, copy `next_page` from the response into the `page` query parameter of the following request. Archived resources are left out of the results unless the request passes `include_archived=true`.